`allow_mcp_servers` is an optional boolean in the `limited` network policy of a Claude API cloud environment (beta, `POST /v1/environments`). Setting it to `true` permits outbound access to the MCP (Model Context Protocol) server endpoints configured on the agent, in addition to the domains listed in the `allowed_hosts` array. Its default is `false`, so that extra access has to be switched on explicitly.

```json
"networking": {
  "type": "limited",
  "allow_mcp_servers": true,
  "allowed_hosts": ["api.example.com"]
}
```